An agent session that runs long enough to be summarized three times ends up sending one summary, the third. Each new round starts from a request whose history opens with the summary then in use, and the result takes over from it. Sending the older one alongside the newer one produces a 400, because the Claude API rejects a request with more than one `compaction` block. That is how on-demand compaction (beta `compact-2026-09-04`) is repeated.